How many incidents and pages came in this week compared with last week, how many fell during business hours versus off-hours, and how many pages were false? A team running Anthropic's On-Call Kit, which puts Claude in an incident channel to post first-pass diagnoses, answers those questions every week with a single standing measure. The kit's `eval/replay.md` names that measure "on-call health".